**Q: My MCP server runs on my laptop and so does my browser. Why can't I give Claude `http://localhost:3000/mcp` as a custom connector?**

Claude reaches custom connectors from Anthropic's infrastructure, so your `localhost` isn't directly reachable. Expose the server over a public HTTPS tunnel with a command such as either of these:

```bash
cloudflared tunnel --url http://localhost:3000
ngrok http 3000
```

Then give Claude the tunnel's `/mcp` URL. Keep the tunnel up only while you test, because it exposes your local server publicly. That matters especially if you built on the lazy-authentication example Express server, which defers sign-in until a protected tool is called: its `/authorize`, `/token`, and `isTokenValid()` are stubs that treat anyone as signed in.